**"Add or change seats": purchasing seats on a Claude Team plan**

The "Add or change seats" button lets an Owner or Primary Owner of a Claude Team plan increase the plan's total seat allocation.

1. Go to Organization settings > Organization and access.
2. Click "Manage" under "Total seats."
3. In the "Seat breakdown" modal, click "Add or change seats."
4. Click "+" next to Standard or Premium.
5. Click "Next" to review the purchase details and billing impact.
6. Check the confirmation box.
7. Click "Confirm & purchase."

The added seats are charged immediately, prorated to the billing cycle.